**Web search setting in Claude for Government**

**Web search** is a setting under Integrations on the **Config** page of the Claude for Government admin portal. It lets Claude search the web, and it applies to Claude Desktop and Claude Code. The default is off. When a tenant administrator or organization owner turns it on, the portal asks them to acknowledge a short description of how search works.